**My type checker rejects `betas` in `anthropic.types.ModelListParams` and on `client.models.retrieve()`. It's just a typing complaint, so I can ignore it, right?**

No, the call fails at run time as well. In version 2.0.0 of the `anthropic` Python package, which uses Claude API version `2026-10-21`, passing `betas` to `client.models.retrieve()` or `client.models.list()` is a `TypeError`. The checker is warning you about that, and `anthropic.types.ModelListParams` really has no `betas` key anymore.

To send beta headers, call the same methods on `client.beta.models`:

```python
# Before
page = client.models.list(betas=[beta])

# After
page = client.beta.models.list(betas=[beta])
```

Move `retrieve()` in the same way. The beta methods return `BetaModelInfo` instead of `ModelInfo`, so adjust any annotations on the results.